**I was going to leave the model list empty and let Claude Desktop discover what's available on Bedrock Mantle. That works, right?**

It won't. Amazon Bedrock Mantle has no model-list endpoint, so Claude Desktop on 3P (third-party inference) can't perform model discovery with this provider. You have to name the models yourself, which makes the `inferenceModels` key required for Mantle. In the in-app configuration window (**Developer > Configure Third-Party Inference…**), go to **Models** and add at least one **Model list** entry before you export the configuration for deployment.